**How are the scopes split for registrations on Zoom Events on-demand channels?**

Zoom's classic OAuth scopes use the `zoom_events_vod_registration` family for registration on video-on-demand (VOD) channels, with four entries in the Zoom plugin's reference (anthropics/knowledge-work-plugins). On the read side, `zoom_events_vod_registration:read` ("Read VOD channel registrations") and `zoom_events_vod_registration:read:admin` ("Read VOD channel registration settings") each list List VOD Registration and Get VOD Registration Questions. On the write side, `zoom_events_vod_registration:write` and `zoom_events_vod_registration:write:admin`, both described as "Update VOD channel registrations", each list VOD channel registration and update VOD channel registration questions.